**When do 1M-context sessions in Claude Code auto-compact? And what about compaction timing out on huge contexts?**

Claude Code 2.1.260 improved auto-compact, the automatic compaction of a session's context, for models with a 1M-token context. With that release, Opus and Fable sessions compact shortly before they reach the 1M-token limit.

The timeout was addressed in the same version. Recovery compaction on very large contexts used to time out at 10 minutes, and 2.1.260 changed it so that it no longer does. If you hit that 10-minute cutoff on an older build, 2.1.260 is the release that removed it.